To judge an executor and advisor pairing, it helps to know how the advisor model scores when it does the tasks alone. Anthropic measured that on its internal agentic-coding benchmark on October 7, 2026: with a single attempt per task, the model passed 317 of the 370 repository tasks, or 85.7%. It ran at its default effort, `high`. The model was the released version of Claude Fable 5.1, as opposed to the pre-release snapshot used in the August 2026 runs.